**Central settings for the terminal tool, and a missing category**

Priya manages a software team at an agency. She has been emailing developers a list of preferred command-line settings and hoping they apply them. When she looks in the admin portal for a central place to set them, she finds nothing for the coding tool.

Claude for Government has a **Claude Code** category on the **Config** page, covering items such as blocked commands, hooks, plugin sources and version limits. While Claude Code is in early access, the category appears only once the agency has access, which explains its absence. When it is available, Claude for Government delivers those settings to the Claude Code command-line tool after a member signs in. In Claude Desktop 2.9939.2 or later, the settings can also reach Code sessions inside the desktop app.